Catalog, review, policy, order, metric, message and web content is treated as third-party content by the anthropics/commerce-agents reference agents, so each such tool result is cleaned and labeled. Invisible and control characters are removed, the text is NFKC-normalized, and fence markers, forged turn markers and special tokens are replaced. The result is wrapped in the label for the agent's role, with `max_fenced_chars` as the cutoff for its length. The executor covers every handler through `_fenced`, and the function doing the work is `Fence.fence_payload` in `commerce_common/fencing.py`.